Losing all public interaction within the community for good is the consequence reserved for a demonstrated pattern of violating community standards. Such a pattern includes harassing an individual, showing aggression toward or disparaging classes of individuals, or sustained inappropriate behavior. Among the four enforcement levels in the Code of Conduct of the GitHub repository anthropics/claude-tag-plugins, this one comes fourth and is titled Permanent Ban.